**Testing a Claude Code webhook channel with `curl`**

`curl` can simulate a webhook for a Claude Code channel, a research preview MCP server that pushes events into a session. From a separate terminal, POST to the server's port (8788 here):

```bash
curl -X POST localhost:8788 -d "build failed on main: https://ci.example.com/run/1234"
```

With a server named `webhook` that sends path and method as metadata, Claude's context receives:

```text
<channel source="webhook" path="/" method="POST">
build failed on main: https://ci.example.com/run/1234
</channel>
```

The terminal shows a one-line summary instead of the raw tag: `← webhook: build failed on main: https://ci.example.com/run/1234`.